**Q: For a whole repository, I assume an admin flips a switch for each of Claude Ship's three parts, and developers still type /ship each time?**

Not quite, in two respects. Once Claude Ship is turned on for an entire repository, it works automatically across the team's pull requests, and developers don't need to invoke the `/ship` command in Claude Code. The three parts also start differently. An admin turns on Code Review, which reviews pull requests, and PR Steward, which works on fixes, for each repository. Claude Approvals, which applies the team's approval policy, starts when a connected repository has a policy file on its default branch. An admin can turn Claude Approvals off.